**Design note: what can change beneath a typed Ruby codebase that calls Claude**

A team that type-checks its Ruby code with Sorbet wants a policy for updating the `anthropic` gem. Three layers matter.

**The API version.** Each request to the Claude API runs against an API version. The Anthropic Ruby SDK ties that choice to its own major version: requests use whichever API version was current on the release of that major. Moving to a newer API version therefore means a major upgrade of the gem. Release 2.0.0 is the first one that uses `2026-10-21`. Policy: plan a major upgrade as an API migration.

**The type definitions.** The package follows SemVer conventions, the semantic versioning scheme in which a breaking change calls for a new major version. Improvements to the `*.rbi` and `*.rbs` files, which are non-runtime type definitions, are classed as non-breaking. Policy: rerun the type checker after every gem update, not only after major ones.

**The undocumented surface.** Code can step outside the documented fields in both directions:

```ruby
anthropic = Anthropic::Client.new
message = anthropic.messages.create(
  max_tokens: 1024,
  messages: [{role: "user", content: "Summarize our changelog"}],
  model: :"claude-opus-5-6",
  request_options: {extra_body: {my_body_parameter: "example"}}
)

puts(message[:my_undocumented_property])
```

Bracket access on the response reads a property that is not documented. On the way out, `extra_body`, along with its siblings `extra_query` and `extra_headers`, adds parameters to a call on any endpoint. Because an `extra_` entry replaces a documented parameter that shares its name, security requires that it carry trusted input data only. Policy: keep such calls in one module and review them during each upgrade.